A museum's digitization team uploads big scanned catalogs for an agent to describe. Their developer has already raised the proxy's size limit and total request time, yet two settings remain at old values: the proxy collects each request before forwarding it, and it closes quiet connections after one minute. She wants to know what those should be before the next batch.

The uploads use the Files API on a self-hosted Claude Managed Agents server, where the feature is in preview. For `POST /v1/files`, the proxy should have buffering turned off, and its idle timeout (how long a quiet connection stays open) should be longer than 10 minutes. The one-minute value falls far short.

These two settings belong with the ones she already changed: the same route must allow 500 MB bodies and 50-minute requests, because proxies in front of the server have to accommodate large, slow uploads.